Someone looking through CloudTrail for vault activity on Claude Platform on AWS should check Management events, not Data events. That event type applies to every Claude Managed Agents route under `/v1/vaults`, credential routes included. The IAM action differs by call. Adding a vault with `POST /v1/vaults` needs `CreateVault`, and listing with `GET /v1/vaults` needs `ListVaults`. On `/v1/vaults/{id}`, a `GET` is authorized by `GetVault`, a `POST` by `UpdateVault` and a `DELETE` by `DeleteVault`. Archiving through `POST /v1/vaults/{id}/archive` has its own action, `ArchiveVault`.